**Q: I'm new to Claude on Vertex AI and I send the same long prompt over and over. Does Claude notice the repetition and cache it by itself?**

Not in the approach taught by Claude Academy's course on Claude with Google Cloud's Vertex AI. There, work done on messages isn't cached automatically. You have to mark a block yourself with a cache breakpoint, a marker telling Claude to cache the work up to that point. The marker is a `cache_control` field with type `ephemeral`:

```python
user_message = {
  "role": "user",
  "content": [
    {
      "type": "text",
      "text": long_prompt,
      "cache_control": {"type": "ephemeral"}
    }
  ]
}
```

Here `long_prompt` is a Python variable holding your repeated text. Your first request with this marker writes to the cache, and follow-ups with identical content up to and including that block can read from it.